To find relevant answers about Ableton products, Claude can look through manuals, official release notes, articles from a knowledge base and transcripts of video tutorials. This searching comes from Ableton Knowledge, a plugin that Ableton made for Claude. What comes back is not guaranteed to be right. The plugin's marketplace listing cautions that results may have gaps, be out of date or be wrong, and it says that important information should always be checked against official documentation.